**Can I sign the self-hosted Agent Proxy's certificates with our company CA? We already have an intermediate CA that every machine trusts.**

No. The self-hosted Agent Proxy, the public beta proxy that you point your Claude Code self-hosted runners at, needs certificate authorities (CAs) created for it alone. Don't reuse your corporate root CA or a corporate intermediate CA.

You need two of them: an interception CA and a serving CA. The serving CA signs the certificate on the proxy's listener, which is the address that runners connect to. Create both new, keep them exclusive to the proxy, and then have your runners trust them. A finished setup is one in which only the proxy uses those CAs.